The output of `ant auth print-credentials --env`, from the Claude API's `ant` CLI, is a set of bare `KEY=value` lines. It defines `ANTHROPIC_AUTH_TOKEN`, plus `ANTHROPIC_BASE_URL` if the profile has a base URL. The lines contain no `export`, so the evaluation is wrapped in `set -a` and `set +a`, which auto-exports the variables to child processes:

```sh
set -a; eval "$(ant auth print-credentials --env)"; set +a
python my_script.py   # SDK picks up ANTHROPIC_AUTH_TOKEN
```